**Friendly replies, but the spreadsheet never gets opened**

An agent for tallying charity raffle results answers promptly, announces that it will run a script, and then hangs on that step indefinitely. Its developer uses self-hosted Claude Managed Agents in the Docker Compose development stack.

Tool calls there rely on workers, which poll the environment and run each session in a sandbox container. With no worker polling, the agent still replies, but its tool call never finishes. The workers log under the Compose service named `sandbox`:

```bash
docker compose logs sandbox
```

One cause shows up as an exit message naming `CMA_DOCKER_SOCKET`, which a worker prints when it can't reach the Docker daemon's socket. The developer sets that variable in `.env` to the daemon's socket path and runs `docker compose up -d` again in the terminal kept for Compose commands.